**Code review: a test matrix that assumes every model runs everywhere**

A pull request added nightly tests for an agent built on Claude's browser use tool, which lets Claude act on webpages in a browser that the application runs. The Python test setup crossed every platform with every model:

```python
platforms = [
    "Amazon Bedrock (bedrock-runtime)",
    "Claude Platform on AWS",
    "Microsoft Foundry (hosted on Azure)",
]
models = ["Claude Sonnet 5.6", "Claude Opus 5.5", "Claude Opus 5.6"]
cases = [(p, m) for p in platforms for m in models]
```

**Reviewer:** The full cross product is wrong for this tool. Through the Messages API, browser use is listed for 13 models on bedrock-runtime, 11 on Claude Platform on AWS, and 7 on Microsoft Foundry (hosted on Azure). Support on one platform doesn't imply support on the next.

**Author:** Which of the nine cases is the problem?

**Reviewer:** Only one. Claude Opus 5.6 is listed for the two AWS platforms and not for Foundry hosted on Azure, so drop that pair. Claude Opus 5.5 is fine on all three, as Claude Opus 5 and Claude Opus 4.8 would be. The Sonnet cases are valid too, because Claude Sonnet 5.6, Claude Sonnet 5.5, and Claude Sonnet 5 each support browser use on all three platforms.

The author filtered out the unlisted pair, leaving eight cases:

```python
unlisted = {("Microsoft Foundry (hosted on Azure)", "Claude Opus 5.6")}
cases = [(p, m) for p in platforms for m in models if (p, m) not in unlisted]
```